A market research agent runs several server tools, starts writing its report, and is then refused. The developer retries on another Claude model, sends the half-written report along, and expects the first attempt's costs to be returned. They remain on the bill.

Fallback credit, the Claude Platform beta he enabled with the header `fallback-credit-2026-07-01`, has a narrower job. It reprices the tokens that the refused request read from its cache, billing them on the retry at the fallback model's cache read price instead of its write price. It doesn't refund the refusal, and it doesn't refund server tools that ran before the refusal. The partial response that he sends back on the retry is billed as normal input.

His cost model should keep the earlier tool charges and any charge for the refusal, count the half-written report as ordinary input, and apply the discount only to the previously cached tokens.